**This key can read** is the option that sets the access of a Claude for Government admin API key, a read-only credential for scripts. It offers **Compliance activity feed**, which is for the Compliance API, and **Usage and cost reports**, which is for the Analytics API. Either one or both can be selected. The selection is made when the key is created, and it can't be changed afterward.